**Worked example: a billing refactor beside another Claude Code session**

Priya needs to refactor a billing module across a dozen files, and a second Claude Code session is already busy with authentication in the same codebase. She follows the two habits for long sessions: scope first, then steer during the run.

**Separate the files.** Two sessions editing the same files would conflict, so she starts hers in a worktree, which is an independent file tree for one session. She names it on the command line:

```
claude --worktree billing-refactor
```

The project's tests rely on an environment variable file that git ignores. It is listed in `.worktreeinclude` at the repo root, so Claude Code copies it into her worktree without the file ever being committed.

**Scope the work.** She uses plan mode, in which Claude is told to research and leave source files unedited. Claude reads the billing code, identifies what has to change, and gives her a plan to review.

**Define the finish.** Priya can state what "done" means more precisely than she can list the steps, which is the case for `/goal`. She sets a completion condition:

```
/goal all tests in src/billing pass, and the type checker reports zero errors
```

The evaluator that confirms a goal reads only the transcript, and both parts of her condition appear there as output from the test run and the type checker.